One Python script that handles both invites and groups for a Claude Enterprise organization has to use two different namespaces of the Anthropic SDK. Sending, listing, fetching and withdrawing invites goes straight through the client's `organization` attribute (`client.organization.invites.create`, `.list`, `.retrieve`, `.delete`). Group calls to the Admin API take an extra step through `beta`, as in `client.beta.organization.rbac_groups.list`.

```python
client = anthropic.Anthropic()

invites = client.organization.invites.list(limit=20)
groups = client.beta.organization.rbac_groups.list(limit=20)

for group in groups:
    print(f"{group.id}: {group.name} ({group.source_type})")
```